**How do I page through a long past conversation in the Python Agent SDK? Do I need `await`?**

Use `get_session_messages()`, with no `await`: it is synchronous and returns immediately.

```python
def get_session_messages(
    session_id: str,
    directory: str | None = None,
    limit: int | None = None,
    offset: int = 0
) -> list[SessionMessage]
```

Only `session_id` is required. For paging, `offset` sets how many messages to skip from the start (default `0`) and `limit` caps how many come back (default `None`). `directory` names the project directory to look in; when you omit it, the function searches all projects. The result is a list of `SessionMessage` objects.

```python
from claude_agent_sdk import get_session_messages

second_page = get_session_messages(
    "550e8400-e29b-41d4-a716-446655440000", limit=50, offset=50
)
```